**Adding `left_click` to my ask-first set covers mouse approvals, doesn't it?**

It covers one of eight. In the beta computer toolset of the Claude Python and TypeScript SDKs, a `confirm` callable that prompts only for tools in an `ASK_FIRST` set approves the rest, so list the whole click group next to the keyboard group:

```python
KEYBOARD = {"type", "key", "hold_key"}
CLICKS = {
    "left_click",
    "right_click",
    "middle_click",
    "double_click",
    "triple_click",
    "left_click_drag",
    "left_mouse_down",
    "left_mouse_up",
}
ASK_FIRST = KEYBOARD | CLICKS
```

In TypeScript, declare `KEYBOARD` and `CLICKS` as arrays of the same names and combine them:

```typescript
const ASK_FIRST = new Set([...KEYBOARD, ...CLICKS]);
```

A person is then asked before keyboard input and before clicks, drags, and mouse button presses or releases. Tools in neither group still run unasked.